A ski resort's lift-status tools run on Kubernetes, and the site reliability engineer wants the pods restarted only when the new certificate is known to be good. She has been checking by hand and restarting in a second terminal.

For a Claude Enterprise MCP tunnel on Helm, switching to a certificate authority (CA) that setup added uses one sequence that does both. It requires OpenSSL 3:

```bash
kubectl -n mcp-tunnel get secret mcp-tunnel -o jsonpath='{.data.ca\.crt}' | base64 -d > ca.crt
kubectl -n mcp-tunnel get secret mcp-tunnel -o jsonpath='{.data.tls\.crt}' | base64 -d |
  openssl verify -no-CApath -no-CAstore -CAfile ca.crt &&
  kubectl -n mcp-tunnel rollout restart deployment/mcp-tunnel &&
  kubectl -n mcp-tunnel rollout status deployment/mcp-tunnel
```

The first command saves the stored CA and replaces any `ca.crt` already in the current directory. The second verifies the stored server certificate against that CA, and the restart happens only when verification passes. Without `OK`, she revokes nothing. An install with another name uses that name in place of `mcp-tunnel`.